`claude auth logout`, run in the terminal, signs a developer out of all accounts in Claude Code. It also removes the developer's saved MCP server logins and plugin secrets. For a developer signed in to an organization managed from the Enterprise Admin Console, the command deletes the stored copy of the organization's settings as well, and those console settings then don't apply to Claude Code on that computer.

```
claude auth logout
```